If a customer's drawing carries no revision, or the customer mentions that a change is on its way, the gap gets recorded in two places. It is entered in the missing register, which lists what the request for quote never stated, and it is also turned into a question for the customer. Neither step replaces the other. Claude receives this instruction from the `customer-inquiry-intake` skill, which handles incoming RFQs in Anthropic's Claude for Manufacturing plugin.